Waiting for a full Claude API response before showing anything is unnecessary when thinking is involved and the response is streamed. While Claude works on a multi-step problem, such as debugging code, the application can already put a summarized account of that reasoning in front of the user piece by piece, with the answer following. The text shown early is the thinking summary, which another model writes from Claude's full thinking. Anthropic's example of this progressive display is titled "Streaming thinking summaries".